**Q: I've run oncall for years, and "it's stuck, probably infra" is the most useless sentence in any incident. What does claude-tag-oncall require before Claude says that?**

In the time chart of Anthropic's claude-tag-oncall plugin, "stuck" needs a stated threshold: no progress in the layer's own source for far longer than its typical step. For the largest time bucket and for every problem, Claude names the mechanism in that layer's own units. That means requests/s or ms per request for service time, bytes for a download or clone, and attempts × timeout for a retry loop. When a problem is attributed to infra, Claude must say whether it is specific to this subject or fleet-wide, with at least one comparison sample.